`pandadoc-documentation`, one of the skills in the PandaDoc plugin for Claude, answers questions about PandaDoc as a product and questions from developers. Its Claude marketplace listing says the answers come from the current PandaDoc Help Center and the developer documentation. The listing suggests using it when someone asks how a PandaDoc feature works or how to configure that feature.